Suppose a check of a developer's computer shows Claude Code running through a gateway, through a cloud provider, or on credentials supplied by `apiKeyHelper`, `ANTHROPIC_AUTH_TOKEN`, or `ANTHROPIC_API_KEY`. If that connection isn't eligible for Claude Enterprise's HIPAA configuration, the developer can keep working, but Claude Code doesn't apply the configuration to the session. An IT or security administrator who wants to stop those connection types can block all of them with Claude Code's managed settings.